`customize.meetingInfo` is a Component View option in the Zoom Meeting SDK for Web that determines which meeting info fields are displayed, namely topic, MN, passcode and invite. It belongs to the `customize` object in this call:

```js
client.init({ customize: { ... } })
```

The partner-built Zoom plugin for Claude attaches a warning to it: the option governs only what the SDK UI displays, and the meeting's underlying security settings stay as they are.